**Different settings for different people in Office**

An engineering consultancy runs Claude in Excel and Word through a third-party platform. Its administrator faces two requests. Some employees need their own connection values, and the bid team wants tools and skills that the design team does not use.

Two slash commands in the `claude-for-msft-365-install` plugin handle per-user setup of the Claude for M365 add-in. For connection values that differ by person, he runs this from inside Claude; it writes them via Microsoft Graph extension attributes:

```
/claude-for-msft-365-install:update-user-attrs
```

For the teams' differing tools, he builds a bootstrap endpoint, which supplies per-user MCP servers (the remote servers behind connectors), skills and dynamic config:

```
/claude-for-msft-365-install:bootstrap
```

The first command covers connection values, and the second covers MCP servers, skills and dynamic config.